`anthropic_workspace` is the resource of the Anthropic Terraform provider that defines a workspace in an Anthropic organization. It takes a `name` argument. The example in the provider's README defines a workspace named research, and it is applied by first setting up a credential and then running `terraform init` and `terraform apply`.

```hcl
resource "anthropic_workspace" "research" {
  name = "research"
}
```